`claude_code_key_creator_not_member` and `organization_on_hold` are error codes that the Claude API's List Skill Versions endpoint (`GET /v1/skills/{skill_id}/versions`) can return. Both come with HTTP status 400. The code is delivered as the value of `error.details.error_code` in the response body. These two are in addition to the general HTTP errors, which any method of the API can return.